You attached your bucket through the Admin API, disabled human review in the same request, and want to know whether the change has landed. For Enterprise Frontier Safeguards (EFS) customer-owned storage, a Claude Platform beta, it can be as long as 2 hours before Anthropic Human Review is off. The confirmation is in the workspace's side panel on the Claude Console's Workspaces page, where the value **My organization** should appear for **Case review by**. Reach out to your Anthropic account team before sending real traffic if that value is missing.